Comparing usage between two organizations isn't possible when you ask Claude about usage data on the Enterprise plan. Every chart and summary describes whichever organization you are signed into at the time. This scope is a fixed limitation of analytics chat, the tab under Analytics where Claude answers questions on topics such as spend, seats, and adoption.